The `data` array in a response from the Compliance API remote session list (`GET /v1/compliance/apps/sessions/remote`, Claude Enterprise only) holds one metadata object per session and sits beside the `next_page` pagination token. A session object has these fields:

```json
{
  "id": "cse_01WpQrStUvXyZaBcDeFgHjK6",
  "organization_uuid": "91012d09-e48b-438e-a489-1bebfd8fa6f9",
  "user": {
    "id": "user_01WxYzAbCdEfGhJkMnPqRsTu",
    "email_address": "user@example.com"
  },
  "agent_id": null,
  "started_by_user": null,
  "status": "active",
  "created_at": "2026-07-01T17:04:05Z",
  "updated_at": "2026-07-01T18:00:41Z",
  "product_surface": "cowork_remote",
  "claude_project_id": "claude_proj_01KGp4eZNug9ri4kE35RSppq",
  "scheduled_task_id": null,
  "tags": {}
}
```

This example shows an active, user-owned Cowork session in the cloud that belongs to a project.